Listing a model ID in `availableModels`, Claude Code's model allowlist, doesn't by itself add a `/model` picker row on Amazon Bedrock, Google Cloud's Agent Platform, or Microsoft Foundry. Claude Code adds one only when the ID starts with `anthropic.`, a prefix that Mantle model IDs carry. For any other listed version that lacks a built-in row, add it to a `modelPicker` lineup as well. The lineup accepts IDs in your provider's format.